**Q: Does every connector category in Anthropic's Operations plugin come with a server included, or are there gaps?**

There is one gap: procurement. Of the eight categories in the Operations plugin from the knowledge-work-plugins repository, `~~procurement` is the only one with no included MCP server, the connector that links the plugin to an outside tool. The plugin's CONNECTORS.md shows a dash for its included servers and lists Coupa, SAP Ariba and Zip as options you can connect. The placeholder `~~procurement` stands for whichever procurement tool you add. The other seven categories (calendar, chat, email, ITSM, knowledge base, project tracker and office suite) each have at least one included server.